**Authenticating a request to Linear**

How a request to Linear authenticates depends on which kind of credential is in hand. With a personal API key, the word "Bearer" is left out and the key alone fills the header. With an OAuth2 token, "Bearer" comes before the token. Either way the request declares `Content-Type: application/json` and is POSTed to one URL, `https://api.linear.app/graphql`. The linear-api skill in Anthropic's claude-tag-plugins repository documents this in its reference for the Linear GraphQL API.

```
Authorization: ${LINEAR_API_KEY}    # personal API key
Authorization: Bearer <token>       # OAuth2 token
```